**Getting faster responses from custom skills**

Response speed is something you can improve when Claude works with custom skills, the packages that hold your organization's own knowledge and workflows. The step that the Claude Cookbook notebook "Building Custom Skills for Claude" recommends for this is to reuse skill containers. Among the notebook's best practices for production, container reuse is the implementation of the strategy labeled Caching.